Finding an answer in accounting software often means scrolling through lists and opening records one at a time. One plugin in the Claude marketplace is pitched as a way around that: once it is connected, a person types a request in chat, and Claude answers from the accounting data or carries out the everyday task. That plugin is Zoho Books. Its tagline reads "Accounting tasks made simple with Claude", and its page is claude.com/marketplace/plugins/zohobooks.